No separate fingerprint command exists for a Claude Enterprise MCP tunnel that you deployed through Argo CD, Kustomize or plain `kubectl apply`. To learn which certificate authority (CA) such an install uses on release 3.0.0 or newer, and assuming it doesn't use your own server certificate, borrow the Helm command. It pulls `ca.crt` out of the secret named `mcp-tunnel` in the namespace of the same name; substitute your install name if it differs.

```bash
kubectl -n mcp-tunnel get secret mcp-tunnel -o jsonpath='{.data.ca\.crt}' | base64 -d |
  openssl x509 -noout -fingerprint -sha256 | cut -d= -f2 | tr -d : | tr A-F a-f
```